A developer at a restaurant reservation service keeps a shared chat thread where teammates are asked to post whenever they alter which codebases Claude can use from Slack. People forget, and the thread has gaps.

Claude Platform already records these changes. Claude's GitHub access in Slack comes from a Claude Tag Bundle, which holds a write access list (`repositories`) and a read-only list (`read_only_repositories`). When a Bundle's repositories change, an event is recorded in the Claude Tag Activity Feed, so the history doesn't rest on people remembering to post.

The feed and a read of the Bundle answer different questions. Retrieving the Bundle's repositories through the Claude Tag API returns both lists as they stand now, while the Activity Feed event records that a change occurred. The Claude Tag API is in beta and open to Claude Enterprise organizations only.